**Wait or raise the cap: blocked usage on a sales-assisted Claude Enterprise plan**

When people in a sales-assisted Claude Enterprise organization are blocked from further usage, there are two ways forward. The organization can wait, because usage returns when the next billing period begins, or someone with billing authority (an Owner, the Primary Owner, or a custom role with Billing set to "Can manage") can set a higher ceiling. Sales-assisted plans have no credit balance to run down, so that ceiling is the spend limit. Any questions should go to the account manager.